**The 5-business-day escalations in MCP**

Five business days is the response time for three kinds of escalation in the Model Context Protocol (MCP) project, and all three have a Core Maintainer as the second step. Two reviewers at odds over a pull request turn first to the Maintainer whose scope covers it. Working group participants turn first to their WG Lead, and interest group participants to their IG Facilitator, the leaders of those groups. The project classes each of these as a technical disagreement.